Smart reports, a feature of Claude Enterprise plans, show how an organization uses Claude. They serve two purposes: helping the organization understand adoption and helping it plan its investment in Claude. One use is explicitly ruled out. Smart reports aren't designed for evaluating an individual's performance or for making employment decisions, and they should not be used for either.